A platform engineer has allowed a remote build host for his team, yet one developer's session is rejected the moment it starts, with a message naming a kind of credential. A colleague who connects through the company gateway has no trouble.

The cause is the credential type. SSH remote sessions in Claude Desktop's Code tab are turned on by `sshHostAllowlist`, the list of hosts users may connect to, added in beta for third-party (3P) deployments in v1.40609.0 (2026-08-27). At that release they worked with a gateway, a Claude API key or Foundry. They worked with Bedrock and Vertex only when those used token-based credentials. File-based credential kinds were refused at session start, and the message named the kind. For a developer on Bedrock or Vertex, the fix is to move to token-based credentials.